**Q: How do I get shorter reports from Claude Fable 5 without cryptic shorthand?**

Ask for the outcome first, and define brevity as choosing what to include. Open with something like:

```text
Lead with the outcome. Your first sentence after finishing should answer "what happened" or "what did you find": the thing the user would ask for if they said "just give me the TLDR." Supporting detail and reasoning come after. Being readable and being concise are different things, and readability matters more.
```

Then tell Claude Fable 5 how to shorten its output: drop details that wouldn't change what the reader does next. Say explicitly that it should not compress the writing into fragments, abbreviations, jargon, or arrow chains like "A → B → fails". That part of the prompt addresses the shorthand you want to avoid.